"Not tried" is one of the four Status values in the options table of a measured latency search, which compares many changes to a Claude API workload on an eval. The label never stands alone: it carries the reason that the lever, or candidate change, was skipped. Eight reasons are available: doesn't apply here, not available, already in the baseline, not asked for, small expected gain, above your cost limit, out of budget, and needs an eval. The baseline is the workload's current setup.